**Q: I assumed the Test connection button in Claude Desktop's third-party setup verifies every provider. Can I rely on it for Vertex AI?**

Not in every case. In the in-app configuration window for Claude Desktop on 3P (third-party inference), **Test connection** normally sends a test request to your inference endpoint. There are two exceptions where it does not: some credential kinds of the **Vertex AI** provider, and in-app Google sign-in for Claude Models on Google Cloud (Anthropic managed).

If your setup falls under either exception, check the connection by sending a message in Claude Desktop. With other providers and credential kinds, the button does send the test request to your endpoint.